Wrapping a structured output loop in exception handling is needed in the Claude Agent SDK because a failed run does more than deliver an error result message: an exception follows it. When an agent ends with an error result such as `error_max_structured_output_retries`, Python code needs `try`/`except` and TypeScript code needs `try`/`catch` to absorb what comes next. This raise-after-error behavior belongs to the single-shot `query()` call. In the Python sketch below, placed inside an async function, `todo_schema` is a JSON Schema dict.

```python
try:
    async for message in query(
        prompt="Find all TODO comments in this codebase and identify who added them",
        options=ClaudeAgentOptions(
            output_format={"type": "json_schema", "schema": todo_schema}
        ),
    ):
        pass  # handle messages
except Exception as error:
    print(f"Session ended with an error: {error}")
```